A theme-park operator wants to add the same seasonal-hours file to every plugin its staff use, so a developer loops over the whole inventory and uploads a fresh build to each. Some uploads work, and others come back with `403` or `400`.

In the Plugins API for Claude Enterprise organizations, `POST /v1/organizations/plugins/{plugin_id}/versions` accepts only plugins that meet two conditions: the organization owns the plugin, and its marketplace is `manual`. The refusals in the loop correspond to those conditions:

| Plugin | Response |
| --- | --- |
| Owned by a member | `403` |
| In a marketplace synchronized from Git | `400` |

For a plugin synchronized from Git, the edit belongs in the repository. The loop should therefore upload only to organization-owned plugins, whose `owner` is `{ "type": "organization" }`, in `manual` marketplaces. A `400` can also mean that the upload broke the upload requirements or that the manifest `name` differs from the plugin's `name`.